The 1080p resolution is a balanced choice for images sent to Claude Opus 4.8 during computer use, the capability in which the model operates a computer. Internal computer use testing shows that it provides a good balance of performance and cost. It sits within the supported range, which extends to a maximum of 2576px / 3.75MP, and your own testing is still the way to find the ideal settings for a given use case.